Some of the Material Contracts listed on a purchase agreement's disclosure schedule require consent for the deal, and a deal team needs an internal record of which ones. That record is kept apart from the schedule rather than written into it. In Anthropic's corporate-legal plugin (GitHub repository anthropics/claude-for-legal), the record is called the consent tracking overlay, and Claude is instructed to build it in Step 5 of the `material-contract-schedule` skill.